Writers upload anything from a short story to a full novel to a manuscript-tagging service. Its developer wants to show a cost estimate before each run on Claude Haiku 5.5 and has coded a single per-token price.

The estimator needs a branch, because Claude Haiku 5.5 is priced by prompt length. The dividing line is 100,000 tokens. Rates are in USD per million tokens (MTok):

| Rate | Prompts up to 100,000 tokens | Prompts over 100,000 tokens |
| :-- | :-- | :-- |
| Base input | $0.10 | $0.50 |
| 5-minute cache writes | $0.125 | $0.625 |
| 1-hour cache writes | $0.20 | $1 |
| Cache hits and refreshes | $0.01 | $0.05 |
| Output | $0.50 | $2.50 |

The cache rows cover writing a prompt prefix to the prompt cache and reading it back. Every rate, output included, is five times higher in the long-prompt column. A prompt of exactly 100,000 tokens falls in the cheaper one.